**Runbook: collecting rate limits for each workspace from a shell**

*Purpose.* Before a traffic increase, an on-call engineer gathers the rate limits of the organization and of every workspace, using the Claude Admin API through the `ant` CLI and curl.

**1. Enumerate the workspaces.** Use `ant beta:organization:workspaces list`. Be careful with `--limit` here: on this command it caps the results, so a value lower than the number of workspaces drops some from the inventory. Four other Admin API lists behave alike: members, invites, workspace members and API keys. For instance, `ant beta:organization:users list --limit 10` never shows an eleventh member. Habits from other `ant` list commands mislead on these five, since most of those commands cap with `--max-items` and use `--limit` for the page size.

**2. Request the limits.** The two endpoints are:

```
GET /v1/organizations/rate_limits
GET /v1/organizations/workspaces/{id}/rate_limits
```

Send them to `https://api.anthropic.com` with the Admin API key in `x-api-key` or `authorization: Bearer`.

**3. Follow the pages.** Both rate-limit lists have supported pagination from launch, in the same manner as the other Admin API lists, and the first response may be partial. curl makes one request and returns one page, as `GET /v1/organizations/users?limit=10` does for members. The script has to issue a new request for every additional page, using the cursor pagination that the Admin API reference describes.

**4. Confirm before reporting.** An entry missing from the output can sit on a page that was never requested. Check that paging ran to the end for the organization and for each workspace.